**Accord and satisfaction template (claim-chart skill)**

Accord and satisfaction has two bases in the claim-chart skill's element templates in Anthropic's claude-for-legal repository: UCC § 3-311 for negotiable instruments, and common law otherwise. The defense's four baseline elements are a bona fide dispute over an unliquidated or disputed claim, an agreement to settle the dispute, tender of performance in full satisfaction, and acceptance of the tender. Counsel confirms the list against the jurisdiction's controlling law before mapping.